**How to set up Cyber Verification Program access on Google Cloud's Agent Platform**

These steps are for an admin of an organization on a Claude Enterprise plan that is moving to Claude Desktop on a cloud provider and needs Cyber Verification Program (CVP) access on Google Cloud. CVP is a verification program that has its own restricted model.

1. **Read the security requirements first.** They do not permit long-lived cloud credentials, and each approved user must sign in as themselves. For Defense Access, the Cyber Verification Program article says when the credential rule applies. Do this before deciding how users authenticate to Google Cloud.

2. **Make sure you have an Anthropic account.** The Verification Portal requires one, even for an organization that works only through a cloud provider.

3. **Link the Google Cloud project in the Verification Portal.** Each cloud account is linked. The equivalent on other providers is an AWS account or an Azure subscription.

4. **Accept the Advanced AI Safety Addendum** on Google Cloud's Agent Platform.

5. **Enable advanced AI capabilities and data sharing.** Do this after accepting the addendum, and repeat it for each model and each location that the organization uses. Google publishes the enrollment steps.

6. **Schedule the wait.** On cloud providers, access to the program's restricted model arrives about five business days after approval. An organization with a committed contract has two more items to handle: a form and a private offer in the cloud marketplace.

Teams that depend on the restricted model should be scheduled with that delay in mind.